Claude Enterprise plan billing is made up of two parts. The first is the seat fee, a fixed charge that pays for access to the platform. The second is usage charges, which Anthropic bills separately and in addition to the seat fee, according to what the organization's team actually consumes. Enterprise prices and plans are subject to change at Anthropic's discretion.